**My batched agent requests all come back `errored`. They work as normal Messages calls.**

I reused the request bodies from my Claude agent for batch processing. They declare the wait tool, and a few have `tool_result` blocks with `status` set. Is a header missing?

**Answer:** No header will fix this, because batch processing doesn't offer async tools, the feature where you answer a slow call with `status: "running"` and deliver its result later. Within a batch, a request ends with an `errored` result if it includes the wait tool or a `status`. Either one is sufficient, so a request that merely declares the wait tool fails too. For batched work, leave both out and send ordinary tool results. Conversations that need async calls belong in regular Messages API requests.